The Claude Code warning containing `isn't a usable size, so Claude Code ignores it` concerns `CLAUDE_CODE_AUTO_COMPACT_WINDOW`, the environment variable for the auto-compact window (the level at which a conversation is compacted). The variable has no effect in that session. Claude Code instead takes the window from `--autocompact`, `/autocompact` or `autoCompactWindow`, and uses the default if none of them is set. Either unset the variable or give it a number:

```bash
CLAUDE_CODE_AUTO_COMPACT_WINDOW=200000
```